Before an application can send Claude only the relevant parts of a document, a developer has extra work to do: building a preprocessing step that splits the document into chunks, providing a search mechanism that identifies the relevant chunks, and choosing among the many possible ways of dividing text. These tasks are among the challenges of the chunking approach used in Retrieval Augmented Generation (RAG).